`thread` and the `message-threads-2026-08-12` beta are both absent from the fallback request in the hand-written message thread pattern. A message thread (beta, Messages API) lets later requests send only new messages, but some conversations can't use one, for example after a `thread_unsupported_request` error. From then on, each turn sends `system` and the whole conversation: your stored `history` plus the turn's `new_messages`. In Python:

```python
reply = client.beta.messages.create(
    model="claude-opus-5-6", max_tokens=16000, cache_control={"type": "ephemeral"},
    system=SYSTEM,
    messages=history + new_messages,
)
```